# Side by side: the Claude Sonnet 4.5 and Claude Opus 4.5 deprecations

Anthropic deprecated two 4.5-generation models in late 2026. Deprecation marks a model as functional but no longer recommended, and retirement ends its availability.

| | Claude Sonnet 4.5 | Claude Opus 4.5 |
| --- | --- | --- |
| Dated ID | `claude-sonnet-4-5-20250929` | `claude-opus-4-5-20251101` |
| Dateless ID | `claude-sonnet-4-5` | `claude-opus-4-5` |
| Notice | September 30, 2026 | November 23, 2026 |
| Claude API retirement | November 30, 2026 | January 22, 2027 |
| Replacement | `claude-sonnet-5-6` | `claude-opus-5-6` or `claude-opus-5-5` |

**What they share.** Each retirement included the dateless ID, which names the same model as the dated one. Changing `claude-opus-4-5-20251101` to `claude-opus-4-5` therefore gains no time, and code using either string on the Claude API must be migrated before January 22, 2027.

**How the replacement advice differs.** The Sonnet notice offered one target, Claude Sonnet 5.6, and the Claude Sonnet 5.6 migration guide covers the move. The Opus notice offered two and ranked them: Claude Opus 5.6 first, and Claude Opus 5.5 for an organization unable to meet Claude Opus 5.6's data retention requirement.

**Where Sonnet 4.5 continued.** Its November 30, 2026 retirement applied to Anthropic-operated platforms. On Amazon Bedrock (`bedrock-runtime`), which a partner operates, the model remained available with deprecated status.

**A date exception for Opus 4.5.** On Microsoft Foundry, Azure subscriptions that sent it requests before January 22, 2027 were given until February 22, 2027.